Update Bundle is the Claude Tag endpoint in Anthropic's beta organization API that changes a Bundle's name, description or instructions. A Bundle is the resource that also holds Plugins, repository access, credentials and domains.

```
POST /v1/organizations/claude_tag/bundles/{bundle_id}
```

The update is partial, so a field left out of the request is unchanged. To clear `description` or `instructions`, the caller sends null or an empty string for that field.